Lena is designing an internal library that her colleagues will use to call Model Context Protocol (MCP) servers. Her first draft has one global time limit. A teammate complains that quick address lookups hang too long when something fails, while another says annual report generation is cut off too early. Both have started creating separate copies of the library with different limits.

Her library counts as middleware, and MCP version 2026-07-28 says that SDKs and other middleware SHOULD allow request timeouts to be configured on a per-request basis. A timeout here is the period a sender waits for a success or error response before it SHOULD cancel the request and stop waiting. Lena therefore lets callers set the limit on each request, giving the lookup a short timeout and the report a long one.